A travel agency's itinerary service runs in staging and production, and its developer maintains a home-made loader that passes connection settings to the Claude client. For API key authentication on Claude in Microsoft Foundry, the Anthropic SDK's Foundry client already picks these up. It requires an API key plus either a resource name or a base URL, and reads them automatically from environment variables when they are defined:

* `ANTHROPIC_FOUNDRY_API_KEY`: the API key
* `ANTHROPIC_FOUNDRY_RESOURCE`: the Foundry resource name, such as `example-resource`
* `ANTHROPIC_FOUNDRY_BASE_URL`: the full base URL, such as `https://example-resource.services.ai.azure.com/anthropic/`

Each environment sets the key and one of the other two. The base URL variable is an alternative to the resource name in every SDK except C#, so a C# version of the service should set `ANTHROPIC_FOUNDRY_RESOURCE`.